**Is there anything in the Zoom Claude plugin for Flutter? I'm building my own video calling screen.**

Yes. The partner-built Zoom plugin, which lives in the GitHub repository anthropics/knowledge-work-plugins, includes a skill named `zoom-video-sdk-flutter`. It targets Flutter apps that build custom real-time video session experiences with the Zoom Video SDK. Its scope covers four areas: the `flutter_zoom_videosdk` package, event-driven architecture, session lifecycle handling, and mobile platform integration patterns. The skill's file sits at `partner-built/zoom-plugin/skills/video-sdk/flutter/SKILL.md` in that repository.